**Identifying your app and passing environment variables (Python Agent SDK)**

An application can name itself in the User-Agent header through the variable `CLAUDE_AGENT_SDK_CLIENT_APP`. In the Python Agent SDK, that variable and any others are supplied as string pairs in the `env` field of `ClaudeAgentOptions`, which is empty by default. The pairs are layered over the environment the process inherits rather than replacing it. They are not guaranteed to have the last word, since the `env` block of a settings file may override them.

```python
from claude_agent_sdk import ClaudeAgentOptions

variables = {"CLAUDE_AGENT_SDK_CLIENT_APP": "review-bot"}
options = ClaudeAgentOptions(env=variables)
```